The `rubric` in `comparison.json`, the blind comparator's output in skill-creator (Anthropic's claude-plugins-official repository), scores each of the two compared outputs, A and B. Its `content` object scores `correctness`, `completeness` and `accuracy`. Its `structure` object scores `organization`, `formatting` and `usability`. Each output also receives a `content_score`, a `structure_score` and an `overall_score`.

```json
"A": {
  "content": {
    "correctness": 5,
    "completeness": 5,
    "accuracy": 4
  },
  "structure": {
    "organization": 4,
    "formatting": 5,
    "usability": 4
  },
  "content_score": 4.7,
  "structure_score": 4.3,
  "overall_score": 9.0
}
```